**`sessionRef` and the start button in the Zoom Cobrowse customer example**

`sessionRef` is the variable in which the complete customer example of the Zoom plugin's Cobrowse get-started guide stores the session once `ZoomCobrowseSDK.init` succeeds. Until then the start button is disabled and reads "Loading..."; on success it is enabled as "Start Support Session". The click handler later fetches the JWT and calls `sessionRef.start({ sdkToken: token })` inside a try/catch.

```javascript
let sessionRef = null;

ZoomCobrowseSDK.init(settings, function({ success, session, error }) {
  if (success) {
    sessionRef = session;
    document.getElementById("cobrowse-btn").disabled = false;
    document.getElementById("cobrowse-btn").innerText = "Start Support Session";
  }
});
```